**Following one identifier through a Claude API tool call**

When Claude asks an application to run a tool (a function the developer describes in the request's `tools` list), one value ties the request to its answer: the `id`. Tracing it in Python with the Anthropic SDK shows the whole exchange.

**Before it exists.** The program imports `json` and `anthropic`, then builds a client with `client = anthropic.Anthropic()`. No key appears in the code, because the client reads `ANTHROPIC_API_KEY` from the environment.

**Where it is born.** If Claude determines that a tool call is needed, the first Messages API response has `stop_reason: "tool_use"`, which signals that Claude is waiting for the tool's output. The response holds a `tool_use` block with three parts: the tool's name, a unique `id`, and a structured `input`.

**Where it travels.** Your code, not Claude, runs the tool. The second request then carries the identifier twice: inside the replayed assistant content, and in the `tool_use_id` of a `tool_result` block. The two values must match.

```python
tool_use = next(block for block in response.content if block.type == "tool_use")
result = {"event_id": "evt_123", "status": "created"}

messages = [
    {"role": "user", "content": user_request},
    {"role": "assistant", "content": response.content},
    {
        "role": "user",
        "content": [
            {
                "type": "tool_result",
                "tool_use_id": tool_use.id,
                "content": json.dumps(result),
            }
        ],
    },
]
```

Here `response` is the first reply and `user_request` is the text that was originally sent. The three entries are the original message, Claude's previous content, and the result, which `json.dumps` serializes.

**Where it ends.** In a single-call exchange, such as the one-tool example that Anthropic's "Build a tool-using agent" tutorial runs on `claude-opus-5-6`, the second response stops with `"end_turn"` and contains natural language meant for the user.